**Q: How detailed should a skill body be when I convert a subagent? I'm tempted to spell out every last step.**

A: Anthropic's single-agent-loop-kit suggests writing it the way you would brief a capable colleague. The skill body is the text the main agent reads once it loads the skill that replaces a folded subagent. The kit names three things that belong in it: the goal, the steps that are not obvious, and the reason behind each rule. It also names what to cut, which is anything the model would do anyway. Spelling out every step therefore goes further than the kit recommends. Keep the steps a capable colleague could not guess, and attach a reason to each rule you include.